**Q: I've always assumed research ideas mostly go wrong because they're too vague. Is that what the scientific-problem-selection skill in Anthropic's Bio-Research plugin says too?**

Not quite. Its Parameter Fixation Strategy puts most of the blame on the opposite mistake. According to the skill, most failure modes in ideation involve fixing too many project parameters at the outset, meaning the system, the method and the application are all decided together. Vagueness is treated as a real problem as well: a statement such as "I want to do impactful work in cell engineering" is so broad that it causes paralysis. The sweet spot the skill describes lies between these, with one meaningful constraint fixed and creativity working inside that boundary.